**Honestly puzzled: the workflow finished, yet the session kept running afterwards. Is something stuck?**

Probably not. When a dynamic workflow run ends in a Claude Managed Agents (beta) session, the agent gets a notice of the ending and takes a turn on it. The session normally remains `running` through that turn, so the end of the run and the session going `idle` are separate moments.

The sequence can differ in a few situations. An idle with `requires_action` or with `retries_exhausted` can arrive before the agent's turn. The notice can also be held back, either by an interrupt you sent or by the session's budget. After an interrupt, the agent's turn on the notice might not come at all; send a `user.message`, or read the run's `result` from `workflow_run.status_ended` yourself.